**Moving a streamable HTTP MCP server from JSON config into Claude Agent SDK code**

If you copy a remote Model Context Protocol (MCP) server entry out of `.mcp.json` and into application code, check its `type` value. JSON config files allow two spellings for the streamable HTTP transport, because `"streamable-http"` counts there as an alias for `"http"`. Code should use just one of them, as this TypeScript entry does:

```typescript
mcpServers: {
  "secure-api": {
    type: "http",
    url: "https://api.example.com/mcp"
  }
}
```

The reason is the Claude Agent SDKs' `McpHttpServerConfig` type, whose only declared value is `"http"`.